Dependency upgrades at a music-streaming company are handled by a Claude agent that used to check with a stronger model on nearly every ticket. Last sprint someone turned its effort setting down. Now it hardly ever asks, and more upgrades fail their tests.

The agent uses the advisor strategy: a smaller executor model runs the loop and consults a frontier model through the advisor tool, a beta feature. An advisor helps only when consulted, and when the consult rate collapses after effort is lowered, the fix is to restore the executor's effort.

Anthropic saw this pattern on SWE-bench Pro in measurements on earlier models. One pairing consulted on most tasks at the default effort, consulted on few once effort was lowered, and then scored below the executor alone at its default effort. After restoring effort, the team should measure the consult rate again.